`claude-opus-5-6` is the Claude API model ID for Claude Opus 5.6, a Covered Model that requires 30-day data retention. The exception is an organization that is eligible to use the model with zero data retention (ZDR). Claude Opus 5.5, Claude Opus 5, Claude Opus 4.8, 4.7, 4.6, 4.5 and 4.1, and Claude Sonnet 5, 5.5 and 5.6 aren't Covered Models. For Messages API code leaving any of them, the retention requirement is therefore a breaking change: it can make a request fail after the model ID is swapped.